Error code `-32001`, sent with HTTP 400, is the rejection that Model Context Protocol (MCP) SEP-2243 (created 2026-02-04) requires from a server when the standard headers of the Streamable HTTP transport disagree with the request body or are absent. The conformance tests list these cases:

- `Mcp-Method: tools/call` with `"method": "prompts/get"` in the body
- `Mcp-Name: foo` with `"params": {"name": "bar"}` in the body
- no `Mcp-Method` header at all, even though the body is valid

In each case the server MUST reject the request. The SEP is Final and preserved as accepted; the current MCP specification holds the authoritative requirements.